chatbot-nodejs-quickstart (github.com/zoom/chatbot-nodejs-quickstart) is the Zoom Team Chat sample that the Zoom plugin's samples reference marks "Start here". The plugin is a partner-built Claude plugin in Anthropic's knowledge-work-plugins repository, and its reference rates 10 official samples by complexity. This tutorial series is the only one of the 10 rated Beginner, and the reference recommends it for first-time chatbot developers.